`POST /api/v2/logs/events/search` searches raw Datadog logs. The datadog-api skill in Anthropic's claude-tag-plugins repository sketches its body like this:

```
{"filter":{"query","from","to","indexes":["main"]},"sort":"-timestamp","page":{"limit":50,"cursor":"..."}}
```

`GET /api/v2/logs/events` runs the same search through query parameters: `filter[query]`, `filter[from]`, `filter[to]`, `sort`, `page[cursor]` and `page[limit]`. To see which log indexes exist, along with their retention and filters, a client calls `GET /api/v1/logs/config/indexes`.